A front-end developer at a kitchenware store is pulled into a search project. His part concerns the markup of product pages, so he asks whether the plugin his colleagues want to use in Claude has anything aimed at page code.

The plugin is Botify MCP, listed in the Claude marketplace on claude.com, where it is described as bringing a user's Botify search data into Claude. Among its 24 tools, five carry the `html_` prefix:

```
html_code_executor
html_fetch
html_grep
html_pageworkers_preview
html_structured_data
```

These five are the HTML group the developer is asking about. The listing shows their names and does not explain their inputs or outputs, so the names are what he can confirm from it. The full tool list and the "Add to Claude" link are at https://claude.com/marketplace/plugins/botify-mcp.